To measure what share of a mouse cell's counts comes from mitochondrial, ribosomal or hemoglobin genes, those genes have to be picked out by name, and letter case matters. Lowercase `mt-*` marks the mitochondrial genes of Mus musculus. `Rpl*` and `Rps*`, each with a capitalized first letter, mark the ribosomal ones. `Hb*` covers hemoglobin, with Hbp1 left out. These mouse patterns for single-cell RNA-seq quality control appear in the scverse guidelines of the single-cell-rna-qc skill, in the bio-research plugin of Anthropic's knowledge-work-plugins repository.